**Strict tool use: effect of a mismatched call on thinking**

Strict tool use in the Claude API (`strict: true` on a tool definition) enforces a JSON Schema on tool inputs. A call that misses its schema, or names a client tool that isn't in the request, can change how thinking works for the rest of that request. Thinking that the response never returns can still count toward your output token limit. The response might also include no more thinking blocks after that point.